**Three configurations excepted from Cowork's standard artifacts**

Customer-managed encryption keys, zero data retention, or a HIPAA-ready configuration each place an organization outside a change that Anthropic announced for Claude Cowork. That change has Cowork making standard artifacts, which work like any other artifact in Claude. According to the claude.com changelog, an organization with one of these setups does not make the move and instead continues with the type that Cowork made earlier, known as live artifacts.